# Capacity memo: what changes when customers start paying

**To:** Platform operations
**Subject:** Planning for Linked billing (beta, Claude Platform OAuth, Claude API)

Next quarter, customers can link their Claude organizations to our OAuth app and pay Anthropic for the usage they cause in our product. Those requests keep running in our organization, which has four planning consequences.

**1. Throughput stays ours.** Our rate limits, usage tier, model access, and service tier govern customer-billed requests. We should plan rate-limit headroom for the combined traffic.

**2. Our own spend limits don't restrain this usage.** The limits we configured for the organization and its workspaces don't apply to a request billed to a customer. Two customer-side controls apply instead: the monthly spend cap the customer sets for our app, and their organization's monthly spend limit.

**3. The usage tier's monthly spend cap can still stop everything.** This cap is separate from the limits we set ourselves. Customer-billed usage doesn't count toward it. If our self-paid usage reaches it, though, the Claude API refuses all of our requests with `enforced_spend_limit_reached`, including those a customer would pay for. Heavy internal work late in the month could therefore interrupt paying customers.

**4. Data handling follows our settings.** Our data retention and encryption keys cover these requests. A customer's zero data retention (ZDR), business associate agreement (BAA), customer-managed encryption keys (CMEK), and IP allowlist don't carry over. Linked billing must not be offered to any customer that needs HIPAA, FERPA, or customer-managed encryption key coverage for this usage.

As a Beta Service, the feature's endpoints, parameters, and behavior can change, and it might not suit production use.